**The Spring AI `@Tool` annotation**

`@Tool` is the Spring AI annotation that defines a tool in a Java Model Context Protocol (MCP) server, and it makes MCP tools easy to create and maintain. A tool is a function the LLM can call with user approval. The annotation goes on a method and carries a `description`:

```java
@Tool(description = "Get weather forecast for a specific latitude/longitude")
public String getWeatherForecastByLocation(
    double latitude,   // Latitude coordinate
    double longitude   // Longitude coordinate
) {
    // Returns detailed forecast
}
```

In the weather example, this method lives in the `WeatherService` class.